**I've got an older app pinned to Ruby 3.1, and I'd love to have an agent work on it. Can a Managed Agents cloud sandbox run that, or am I stuck on the newest Ruby?**

Ruby 3.1 is available. Claude Managed Agents (beta) cloud sandboxes, which are the Anthropic-managed containers used by `cloud` environments, have Ruby 3.1, 3.2, and 3.3 installed, along with Bundler and RubyGems for dependencies.

The `ruby` command runs 3.3, the default. To work with 3.1 or 3.2, source the `use-ruby-*` script for that version. The script is on `PATH`, so you don't need to know its directory. Sourcing switches the current shell, so have the agent run your app's commands in that same shell.